A freelance developer has just installed the Zoom plugin for Claude and wants to see a list of his own recordings from one week in March as proof that the connection works. The quick start in the plugin's `zoom-mcp` skill has four steps. First, export the token that the bundled connector expects:

```bash
export ZOOM_MCP_ACCESS_TOKEN="your_zoom_user_oauth_access_token"
```

Second, enable or restart the plugin, which makes Claude restart the bundled MCP server definition. Third, verify discovery by confirming that the client sees the server's four tools: `recordings_list`, `search_meetings`, `get_meeting_assets` and `get_recording_resource`. Fourth, run a first useful call:

```text
recordings_list
  userId: "me"
  from: "2026-03-01"
  to: "2026-03-06"
  page_size: 10
```

The `from` and `to` values bound the dates for the week he cares about.